A connection to megascenes.com and a component for producing finished vector brand marks are the two things bundled in one Claude marketplace plugin. The connection is provided by the component named Logo Generator Megascenes, while the brand mark work is covered by `brand-mark-drawing-megascenes`. Together, these two items make up the listed contents of the Logo Generator plugin.